A developer who needs an order of operations for a React Native app built on the Zoom Video SDK can follow a recommended six-step flow. The app first initializes the provider/SDK config, then registers SDK event listeners, and then joins the session with a JWT token that the backend signed. Once joined, it drives media and features through helpers and reacts to event callbacks for UI and session state. The last step is leaving the session and cleaning up SDK resources. This recommendation comes from the lifecycle workflow page in the video-sdk skill of the Zoom plugin, a partner-built Claude plugin in Anthropic's knowledge-work-plugins GitHub repository.